**Q: If all I'm doing is scheduling, updating and deleting Zoom meetings from code, the Zoom plugin only points me at the REST skill, right?**

That's right. The `zoom-general` skill, part of the partner-built Zoom plugin in Anthropic's knowledge-work-plugins repository, calls this Meeting Automation and maps it to `zoom-rest-api` alone.

Two larger meeting designs take three skills together: `zoom-rest-api`, `zoom-oauth` and `zoom-webhooks`. The first is Meeting + Webhooks + OAuth Refresh, where one design creates a meeting, processes real-time updates and refreshes OAuth tokens safely. The second is the High-Volume Meeting Platform, which covers distributed meeting creation and event processing with retries, queues and reconciliation.